**Worked example: a week of follow-ups in a Claude Tag DM**

Priya already gets meeting prep notes each morning in her direct message (DM) with Claude Tag. They come from a routine, a recurring post that she described to Claude once. This week she adds to it. All of her messages go into the same DM, where the @-mention is optional, so she leaves it off.

**Adding a Monday review.** She asks for a second routine:

> Every Monday morning, list my deadlines and open threads, and flag what is at risk.

On Monday morning, Claude reads her calendar, deadlines and open threads. Its post names the items at risk and gives the reason for each. One entry is a security summary due on Wednesday.

**Protecting time for the deadline.** Priya has her calendar connector on her Claude account, which is what lets Claude create events. She replies under Monday's post:

> Block two hours tomorrow for the security summary.

Claude creates the event. Flagging the deadline did not by itself put anything on her calendar, because Claude adds an event when she asks and at no other time.

**Closing out the week.** She also requests a recap each Friday. Claude drafts it in the DM as a note (an artifact) and does not send it. Priya reads the draft and chooses to forward it to her manager. On another Friday she might send it to a different person or keep it to herself.